**Does an Admin API key use a different host or header than a Compliance Access Key?** *I'm wrapping the Claude Compliance API in a shell script and want one code path.*

One code path works, because the request format is identical for both key types. Send requests to `https://api.anthropic.com`, use a path under `/v1/compliance/*`, and put the key in `x-api-key`. Every request also takes an API version in `anthropic-version`:

```bash
curl --fail-with-body -sS \
  "https://api.anthropic.com/v1/compliance/activities?limit=1" \
  -H "x-api-key: $ANTHROPIC_COMPLIANCE_ACCESS_KEY" \
  -H "anthropic-version: 2026-10-21"
```

What differs is reach, since a credential's type and scopes decide which endpoints it can call. Organizations on Claude Platform on AWS or Claude Models on Google Cloud (Anthropic managed) don't create these keys and use their platform's base URL and credentials.